A browser may show the wrong organization when a member signs in to the Claude add-in for Excel, PowerPoint, Word, or Outlook, and Enterprise Admin Console settings apply only to members who sign in to the admin's organization. "Switch organization" corrects the choice. A member who can't switch chooses "Decline", logs out of claude.ai in the same browser, selects "Log in" in the add-in again, and uses their work Claude account. Before pressing "Authorize", the member checks for the organization's name next to the words "Authorizing for".